**Q: Cards and expenses in Qonto: does Claude handle those?**

Both are covered once Qonto MCP is connected. Qonto MCP is the integration in the Claude marketplace's Qonto plugin that brings a Qonto business account into Claude. On cards, Claude can manage three types: debit cards, virtual cards, and flash cards. On spending, it can handle team expense requests in the account. The plugin's tool list has matching entries, such as `create_card` and `change_card_status` for cards, and `approve_request` and `decline_request` for requests. According to the listing, these actions run with the same access the user already has in the Qonto app.